A supervisory reviewer notices that a draft report lists only four things that could go wrong, all of them about the company itself. The draft is meant to follow Task 5 of the initiating-coverage skill, part of the equity-research plugin in Anthropic's anthropics/financial-services repository, and it falls short of what that task specifies. The Risk Assessment section runs 600-900 words and covers 8-12 identified risks, each with a description of 50-100 words. The risks are organized by category: 4-6 company-specific risks, 3-4 industry/market risks, 2-3 financial risks and 2-3 macroeconomic risks. The four existing entries meet the low end of the company-specific range, but three categories are empty. The reviewer returns the draft with a note to add industry/market, financial and macroeconomic risks.